# Worked example: an unattended Claude Code run in auto mode

A nightly job runs Claude Code with `-p` in auto mode, where a classifier checks actions before they run. One morning the job's stderr log contains this line:

```text
We're changing auto mode to no longer charge for classifier requests in Claude Code. However, this session isn't eligible.
```

**Reading the line.** The server's checks aren't reaching this session, so Claude Code is making classifier requests itself. Those requests count toward token usage as before, and auto mode keeps working, unless the API has stopped accepting them.

**Why the job didn't wait.** In non-interactive mode the notice can't wait for an answer, so the session carries on in auto mode.

**Where the notice appears.** With `-p`, the text goes to stderr. In `stream-json` output it arrives as a `system` warning message, which an Agent SDK application can read from the message stream. An absent notice isn't proof of a fix: once someone acknowledges a notice that names a gateway, Claude Code can skip the text on that machine for 24 hours.

**If the API stops accepting the fallback requests.** On v2.1.337 or later, Claude Code can deny the actions that auto mode would check. A `-p` run is one of the contexts where it denies an action instead of asking. The others are background sessions, agent teammates' split panes, Desktop routines and, by default, the Agent SDK. Denial also replaces asking when `autoMode.soft_deny` or `autoMode.hard_deny` rules come from managed settings or the `--settings` flag.